**Surely `betaZodTool` absorbs any bad tool input from Claude, so my streaming loop needs no `try`/`catch`?**

It absorbs only one of two failures. When a tool has `eager_input_streaming: true`, the TypeScript SDK parses its input at the moment the tool's content block closes. If the parsed input fails the Zod schema, for example through a missing or mistyped field, the beta tool runner never calls `run()` with it. If the JSON cannot be parsed at all, the runner's iteration rejects, and your `for await` loops throw.

That second outcome needs a `try`/`catch` around the loops. The `tool_use` block never completed, so there is no `tool_use_id` to answer with an `is_error` result. Rethrow `Anthropic.APIError`, and otherwise re-issue the turn, with a cap on consecutive failures:

```typescript
runner = client.beta.messages.toolRunner({ ...runner.params });
```